# Spot the defect: a hand-written few-shot prefix

A developer composed this `messages` array by hand as a few-shot example for Claude Opus 5.6 on the Claude Messages API. The request enables the beta for turn-scoped system messages, `mid-conversation-system-clear-at-2026-08-21`. A turn-scoped message (`clear_at: "next_user_message"`) reaches the model only while no user message follows it.

```json
[
  { "role": "user", "clear_at": "never", "content": "Summarize ticket 12." },
  { "role": "system", "clear_at": "next_user_message", "content": "Use bullet points." },
  { "role": "assistant", "content": "- Login fails after reset" },
  { "role": "user", "content": "Summarize ticket 13." },
  { "role": "system", "clear_at": "next_turn", "content": "Stay under 40 words." }
]
```

**Entry 0 is rejected.** The field belongs to system messages alone, and the API says `clear_at is only permitted on role 'system' messages`.

**Entry 4 is rejected.** `next_turn` is not a valid value, which produces `Input should be 'next_user_message' or 'never'`.

**Entry 1 is valid but silent.** An assistant turn and a user message come after it, so the model never receives "Use bullet points." If the text should be seen, remove `clear_at` and it renders on every request. If it should not, delete the entry. The same choice applies to a transcript imported from another system. It does not apply when resending a conversation with the thinking blocks Claude returned: there every message stays exactly as it was, including `clear_at`.

**A follow-up change.** After fixing entry 4, the developer wants it to enable a tool as well. A turn-scoped message accepts only a string or `text` blocks. `tool_addition` blocks, `tool_removal` blocks and `output_config` each return a 400 error on it, so they need their own `role: "system"` message without `clear_at`. Tool changes are separately in beta.